# Questions and Answers: Running `daily-production-report` Unattended

**What work does the skill take over?**
The skill file for `daily-production-report`, in the Claude for Manufacturing plugin, says that every plant holds a morning production meeting. By its account, someone spends 60 to 90 minutes ahead of that meeting putting together the same report by hand from the same four or five exports. The skill produces that report.

**When does it run?**
Chain 3 of the plugin runs it overnight, so the page is ready before anyone requests it.

**What makes an unattended run safe?**
The run is built with three properties. It asks no questions, it reports its own gaps, and it is idempotent.

**What does idempotent mean here?**
Running it again for the same production day rewrites that day's report. A second report is not produced.

**Does the plugin schedule the overnight run?**
No. The trigger is the host's, not the plugin's. The skill therefore instructs Claude never to tell a user that the report has been scheduled.

**Could an overnight run change the production schedule?**
It does not apply any move. For each significant exception, the skill drafts one specific reschedule or changeover move and traces what would follow from it. That draft is not applied, and the skill never proposes a re-optimised day. It also writes nothing to any system of record.